Midway through a backend migration, the developer of a grocery delivery app wants Claude to call the right service. Her first idea is to put the cutover date in the instructions she is writing for an Agent Skill, the `SKILL.md` file that Claude reads when the Skill becomes relevant:

```markdown
If you're doing this before August 2025, use the old API.
After August 2025, use the new API.
```

Text like this does not belong in a Skill. It is time-sensitive information: it will become outdated, and then it will be wrong. The better wording states the method to use without tying it to a date, under a heading such as "Current method." If the earlier API still deserves a mention for historical context, it goes in a separate "Old patterns" section, apart from the instructions that Claude is meant to follow.